# Questions about failures with a Claude Tag authorization server

With this connection type, Claude exchanges an identity token at your OAuth 2.0 token endpoint and calls your APIs with the access token that comes back. Either step can fail.

**How does the server turn down a grant?**
It returns a standard OAuth 2.0 error response, for example `400` with this body:

```json
{"error": "invalid_grant"}
```

Every status outside `2xx` counts as a refusal.

**Will anyone in Slack see the explanation?**
No. The `error` code is all that Claude reads, and `error_description` is never shown to anyone. The reason belongs in your server's logs.

**What happens right after a refusal?**
The agent's request fails with an error, as it does after any other failed exchange, and Claude makes no new attempt for a few seconds. A `Retry-After` header from the token endpoint extends the wait when it arrives on a `429` or `503`.

**Why would a channel that worked yesterday be refused today?**
If the server accepts only the full subjects (`sub` values) of your own agents, which is recommended where the use case allows, the channel's agent ID may have changed. That happens when a Slack channel is deleted and recreated, and it can happen when the channel is shared with another workspace in your Enterprise Grid or stops being shared. Confirm that the new subject starts with your organization's **Subject prefix** from the console, then update the list.

**How can an API make Claude fetch a new access token?**
It can answer `401`, or `403` with a `WWW-Authenticate: Bearer` challenge whose error is `invalid_token`. Claude then discards its cached token, unless that token was just issued, and performs a new exchange on the next request. A `403` without that challenge leaves the cache alone.